**Six reps, six ways of calling a deal risky**

Grace heads sales enablement at a payroll company. Each rep arrives at the team meeting with a different layout and a different idea of what "at risk" means, so half the hour goes to reconciling them. Her emailed template is mostly ignored.

Sharing a customized skill in Claude Cowork solves this. Grace has already edited `/pipeline-review`, the Sales plugin skill that analyzes pipeline health, with her feedback. The customized version carries her stage criteria, her at-risk thresholds and her review doc format.

She shares that skill with her teammates. Every rep then scores their own pipeline the same way, and the team meeting reads from one consistent doc per rep.